**1,024 streams on a gateway connection**

1,024 is the number of streams that the NVIDIA OpenShell gateway allows on a connection, and the audit collector uses up one for each existing sandbox, including stopped ones. The limit matters because nothing removes a sandbox when its session finishes: `/workspace` is kept as the session's way to carry on. Left alone, stopped sandboxes pile up, so old ones should be deleted on a schedule. This is one of the listed limits of the openshell-policy reference in the anthropics/claude-quickstarts repository.